**Q: Could somebody paste a working curl call for the Claude Compliance API's cloud session list? I want everything created from June 2026 onward.**

This request lists remote (cloud) sessions created on or after June 1, 2026, up to 100 per page:

```bash
curl --fail-with-body -sS -G \
  "https://api.anthropic.com/v1/compliance/apps/sessions/remote" \
  -H "x-api-key: $ANTHROPIC_COMPLIANCE_ACCESS_KEY" \
  -H "anthropic-version: 2026-10-21" \
  --data-urlencode "created_at.gte=2026-06-01T00:00:00Z" \
  --data-urlencode "limit=100"
```

The `x-api-key` header carries a Compliance Access Key with the `read:compliance_user_data` scope, and `anthropic-version` is set to `2026-10-21`. The lower time bound goes in `created_at.gte` as an RFC 3339 timestamp, URL-encoded like the other query parameters. The endpoint is available only to Claude Enterprise organizations, and coverage of some products is in beta.